**Onboarding mentioned a token but never took it. Bug?**

*While drafting my agent, the Claude Managed Agents onboarding said I'd need a Linear API token at kickoff, then moved on. Did it forget to ask?*

That was intentional. The onboarding flow treats mentioning a credential and gathering it as two separate moments. A credential is flagged as soon as the agent's design makes it relevant, which for you was when the Linear MCP server was suggested. The early notice keeps the later request from being a surprise.

Collection happens once, at session setup. There the credential binds through `sessions.create()`, and a smoke test exercises it. Keep the token handy for that step.